**Q: My Claude agent already returns the thinking blocks on every loop iteration. What else belongs on my pre-launch checklist for thinking plus tools?**

Returning the blocks is one of four topics. When Claude's thinking runs inside a tool loop, also review these three:

1. **Changes during a turn:** anything your application alters while a turn is still in progress.
2. **Tool choice:** how it works when thinking is in use.
3. **Where thinking appears:** the points in the loop at which thinking shows up.

The third item is where parsing code tends to break. A Claude API response that includes thinking begins with a `thinking` block, so `content[0]` has no `text` field, and with adaptive thinking some responses contain no thinking block at all. Select blocks by `type` and read the answer from `text` blocks.